**Q: Can a `github` source in Claude Code take `path`? I've seen it in a settings file, but now I'm writing a plugin entry.**

It depends on which kind of source you're writing, because `github` names two different objects.

In settings such as `extraKnownMarketplaces`, `github` is a marketplace source, which tells Claude Code where to fetch a `marketplace.json`. Its fields are `repo`, `ref`, `path`, and `sparsePaths`. There, `path` is the marketplace file's location in the repository and defaults to `.claude-plugin/marketplace.json`.

In a plugin entry inside `marketplace.json`, `github` is a plugin source, which tells Claude Code where to fetch that plugin. It takes `repo`, `ref`, and `sha`, and has no `path` field. For your plugin entry, leave `path` out.